Three clients have hired the same contractor to add invoice extraction with Claude: a print shop on PHP, a bakery wholesaler on Ruby and a parts distributor on Rust. She plans to write the reply-handling step once and translate it line by line.

The request idea carries over, since each uses structured outputs, which makes the response follow a raw JSON schema. Reading the result differs among the Claude SDKs. PHP code finds the text block and calls `json_decode()`:

```php
$textBlock = array_find($message->content, static fn ($block): bool => $block instanceof \Anthropic\Messages\TextBlock)
    ?? throw new \RuntimeException('Expected a text block in the response.');
$invoice = json_decode($textBlock->text, associative: true);
```

Ruby code also finds the text block first, then uses `JSON.parse`:

```ruby
text = response.content.find { it.type == :text }.text
invoice = JSON.parse(text)
```

Rust code skips the search and calls `parse_output()` on the response itself, getting a `serde_json::Value`:

```rust
let invoice: Value = response.parse_output()?;
```